Finding out who has not yet opened an invitation takes one question in Claude: "who hasn’t opened the exec dinner invite yet?" Forwarding the last invoice with a note that it's approved, or adding another email account, can be requested in the same conversational way. These uses illustrate read statuses, sending email and multiple accounts in the marketplace listing for the Superhuman Mail plugin.